# The Claude Code category in Claude for Government

The **Config** page in the Claude for Government admin portal has a category named **Claude Code**. Its settings are delivered to the command-line tool once a member has signed in, and from Claude Desktop 2.9939.2 onward they can also reach Code sessions, where members use Claude Code inside the desktop app. During early access, an agency sees the category only after it has been given access.

Several settings begin empty. **Blocked shell commands** blocks nothing until an administrator adds command names such as `curl` or `ssh`, which become deny rules for Claude Code's Bash and PowerShell tools. **Managed hooks** starts at None; a hook added there runs in every member's sessions, for instance to write an audit record after a tool use. Version limits are also unset. Below a **Minimum Claude Code version**, Claude Code does not start and tells the member to update. Above a **Maximum Claude Code version**, the command-line tool does not start; that ceiling applies to the command-line tool only.

Other settings begin at **Blocked**. **Member-added hooks** covers hooks and custom status lines that members configure for themselves or their projects. While it is blocked, managed hooks keep running, as do hooks inside plugins in Claude Desktop. **Sideloaded plugins**, another setting limited to the command-line tool, covers loading plugins, agents, or connector files with a command-line flag. **Opening from the browser** covers whether Claude Code sets itself up to open from links in web pages and editors with a prompt already filled in.